A small business might keep its books in Xero, Zoho Books, MYOB, NetSuite or QuickBooks, and Anthropic's Small Business plugin ranks none of these five above the others. Whichever one is connected supplies the numbers. Currency follows the business as well: each amount is shown with the business's own currency code, and any threshold is measured in that currency. These rules govern the Cash & Finance section of the plugin's business-pulse skill.